Imagine that you took a backup, later deleted a credential and cut off one agent, and then restored that backup while rolling self-hosted Claude Managed Agents back to a release with workload authorization grants (beta, the feature that gets agents OAuth access tokens). Both actions must be carried out once more. Every deletion that followed the backup is repeated, and the steps to stop an agent's access are applied again wherever you had stopped it earlier.